A database insert fails now and then at a translation agency. The table that records decisions about staff requests to Claude declares its organization, conversation and model columns `NOT NULL`, and some incoming payloads break that rule.

The payloads are valid. The service is an AI security server for Inference hooks (Claude Enterprise organizations only), and the prompt frame, the JSON that Anthropic posts before inference starts, defines three fields as string or null:

- `tenant_id`: an opaque identifier for the organization.
- `session_id`: an opaque conversation identifier, when one exists.
- `model`: the public model identifier, such as `claude-sonnet-4-5`, when available.

The developer makes all three columns nullable. She stores `session_id` whole and never parses it. For Claude Code traffic she treats it with extra caution, because there the value is best-effort and asserted by the client.